The third form of the session `agent` parameter in Claude Managed Agents has the type `agent_with_overrides`. It starts from a stored agent and replaces parts of that agent's configuration for a single session. The object takes `id`, plus an optional `version` that defaults to the latest when omitted. Any of five fields can then be overridden: `model`, `system`, `tools`, `mcp_servers` and `skills`. Typical uses are trying a different model or granting an extra tool without versioning the agent.